**Q: I figured Claude Cowork's help with interview outreach ends once the first emails are drafted, and I'd handle replies and scheduling myself. Is that how it goes?**

No. Anthropic's guide "The Founder's Playbook: Building an AI-Native Startup" describes the workflow continuing well past the first draft. As responses come in, Claude Cowork connects to Gmail and Google Calendar via MCP to manage the thread, handle scheduling requests, and get customer interviews on the calendar. It also generates follow-up drafts on a defined cadence. The guide's example is a day-seven follow-up for contacts who haven't responded. As each step completes, Cowork updates your tracking sheet, so you know where every prospect stands in the pipeline.